**Q: A teammate lost the value of one of our Anthropic API keys. I have an Admin API key, so I assume I can fetch the key by its ID and read the secret back out. Right?**

That won't work. The Admin API's Retrieve API Key endpoint (`GET /v1/organizations/api_keys/{api_key_id}`) never returns a key's secret value, even though the call is made with an Admin API key. It cannot be used to recover a lost secret.

The closest thing in the endpoint's example response is a field named `partial_key_hint`, which is truncated:

```json
"partial_key_hint": "sk-ant-api03-R2D...igAA"
```

The middle of that string is replaced by `...`, so you see only a beginning and an ending. If you need a working key of your own, create one on the API keys page in the Claude Console.